**Q: The thread answered 404 when I sent my tool's output. Is that result lost, or do I have to rerun the async job?**

Neither. You still hold the result, and `thread_not_found` only means that this message thread (Messages API beta) can't be continued. Build a new create request from your own copy of the conversation and include the result. In Python:

```python
reply = client.beta.messages.create(
    model="claude-opus-5-6", max_tokens=16000,
    system=SYSTEM, tools=tools,
    messages=history + new_messages,  # new_messages holds the result
    thread={"type": "create"},
    betas=["message-threads-2026-08-12"],
)
```

Here `history` is your saved conversation, and `SYSTEM` and `tools` are what you first sent. Keep this path reusable. The replacement thread can also expire, and on some threads every request with a later result gets the same error.